Marisol runs a small bakery and asked Claude for a wholesale pitch deck. She wants her logo on the title slide and photos of her sourdough throughout, and she had assumed Claude would supply the pictures.

The deck she has is a Claude Slides deck, which opens beside the conversation where she requested it. Pictures are something she should provide, because Claude may not be able to find or create photos for her. Claude Slides gives her two routes. She can attach the logo, product shots and photos to the conversation for Claude to use, or she can drop the image files onto a slide herself. Marisol attaches the logo file with her next message and drags three bread photos straight onto the slide about her product range.